**`updated_at[gte]`, `updated_at[gt]`, `updated_at[lte]` and `updated_at[lt]`**

These filters narrow the Admin API's list of Claude Academy enrollments by last-change time. `updated_at[gte]` and `updated_at[gt]` give a time to read from, and they can also return enrollments that last changed slightly before it. `updated_at[lte]` and `updated_at[lt]` give a time to read to. All four need `order_by=updated_at` and a time that includes a time zone.

```http
GET /v1/organizations/academy/enrollments?order_by=updated_at&updated_at[gte]=2026-10-08T18:04:10Z
```